Aruj Mahajan, Lead Engineer at the recruiting company micro1, explained in Anthropic's case study why micro1 chose Claude for its AI technical interviews. He or she is quoted there directly: "Claude stands out for its general intelligence and ability to truly understand technical queries." On implementation, Mahajan added, "The documentation is very well presented, and the prompting guidelines helped us get exactly what we wanted."